**`ANTHROPIC_MODEL` in Claude Code**

`ANTHROPIC_MODEL` is an environment variable whose value is the name of the model setting that Claude Code should use. Set in a shell before `claude` starts, it lasts for that terminal session. On macOS, Linux or WSL, adding the `export` line to `~/.bashrc`, `~/.zshrc` or the shell's profile file sets it for every session. The value in the example is a placeholder for a real model setting name.

```bash
export ANTHROPIC_MODEL="your-model-setting"
claude
```